**A customer says our app was cut off at its spend cap, but their Anthropic bill shows less than the cap. How can that be?**

The cap and the bill can be calculated at different prices. In Linked billing, the Claude API beta where a customer's Claude organization pays for your app's usage, the app's spend cap (the monthly limit on what your app can bill them) counts token costs and web search fees at list prices, before any negotiated discount. The organization pays for the usage at its own rates. What appears on the bill can therefore differ from what the cap has counted, and a customer with a discount can reach the cap before their bill reaches the same amount. They can raise the cap on their Linked platforms page.